Fully automating every review and audit action for clear-cut spend cases, while sending only the grey areas to humans for judgment calls, depends on an AI that deeply understands a company's policies and SOPs. That division of work between AI and people was offered as an example of a future being built toward. It was described by David Horn, who leads AI at Brex, in Anthropic's case study on Brex's use of Claude in Amazon Bedrock.